`/build-dashboard`, a skill in Anthropic's Data Analyst plugin (`data`), ends its workflow with a step called "Save and Open". Claude saves the dashboard as an HTML file with a descriptive name, for example `sales_dashboard.html`. It then opens the file in the user's default browser, confirms that it renders correctly, and provides instructions for updating the data or customizing the dashboard.